**New to this, so just checking: does the Modern Minimalist theme in Anthropic's theme-factory skill stick to one font family for both the headings and the paragraphs?**

It does. The theme, which lives in the anthropics/skills repository on GitHub, names two typefaces, and both belong to the DejaVu Sans family. Headers are set in DejaVu Sans Bold, while body text is set in DejaVu Sans. Titles and section headings therefore take the bold version, and running paragraphs take plain DejaVu Sans. No other font appears in the Typography part of the Modern Minimalist theme file.